Text editor tool pricing on the Claude API works the way pricing does for other tools used with Claude. Tokens going in are charged at the model's standard input rate, and tokens coming out are charged at its standard output rate. The model that runs the request therefore sets the price. On Claude Opus 5.6 the base rates are $4 per million input tokens and $20 per million output tokens, and a request that uses the text editor tool on that model is billed at those standard rates.